**`CLAUDE_CODE_MAX_CONCURRENT_SUBAGENTS`**

`CLAUDE_CODE_MAX_CONCURRENT_SUBAGENTS` limits how many subagents a session runs at once, and it goes under `env` in Claude Code's managed settings. Claude Desktop v19.39161.1 (2026-12-17) pointed administrators of third-party (3P) deployments to it when the number rose from 20 to 64, or 32 with 4 GB of memory or less, so that large jobs could cost more or hit rate limits. If this was the first managed setting, `parentSettingsBehavior` also had to be `"merge"` to keep Desktop's policy. On Windows where people use WSL sessions, `disableWslSessions` also had to be `false` in machine policy.